The close-month skill in Anthropic's small-business plugin lists these trigger phrases: "close the month," "month-end," "close the books," "reconcile," and "send the close packet to my accountant." It also triggers when an owner asks why revenue or margin moved last month. There is one routing exception: an owner who wants just the reconciliation and its flags, with no forecast refresh and no packet distribution, goes directly to the month-end-prep skill.